**Both options have AWS in them, so AWS runs both, right? I'm comparing Amazon Bedrock with Claude Platform on AWS.**

AWS runs only one of them, and the operator is the main thing that separates the two. Amazon Bedrock is partner-operated: AWS runs the service, release schedules vary, and you get a subset of Claude's features. Claude Platform on AWS is operated by Anthropic, even though it is reached through AWS infrastructure with SigV4 authentication, IAM access control and AWS Marketplace billing.

Because Anthropic is the operator, Claude Platform on AWS matches the first-party API with same-day parity, subject to some per-feature exceptions. The split also shows in model IDs, which carry an `anthropic.` prefix on Bedrock and no prefix on Claude Platform on AWS.